**My agent rewrites its system prompt and trims old messages on every turn. I've always treated that as harmless. Any reason to stop on Claude Haiku 5.5?**

There is one if you send thinking blocks back. A thinking block is the content block that holds the model's reasoning, and on Claude Haiku 5.5 it remains valid only as long as everything sent ahead of it is unchanged. That covers three parts of a Messages API request: the `system` prompt, the `tools`, and every earlier message. Rewriting the system prompt or trimming old messages alters what came before the block, and so does editing the tool list. Treat each Claude Haiku 5.5 conversation as append-only: add new turns at the end and leave what you already sent as it was.